Working automations in minutes, rather than the days or weeks of a traditional workflow build, was what users reported about one Claude-based agent product. In one case a customer assembled a whole multi-agent venture capital firm back-office system in less than a week. Other uses covered competitor monitoring, deal desk pipelines, multi-source research, intelligent email triage and revenue reconciliation across tools such as Stripe and Ramp. The product in Anthropic's case study was Tasklet.